# Worked example: reading a group membership response

A developer calls the Claude API's List Compliance Group Members endpoint and receives this body with status 200:

```json
{
  "data": [
    {
      "created_at": "2025-03-12T18:22:41.123456Z",
      "email": "jane.doe@example.com",
      "updated_at": "2025-03-14T09:05:17.456789Z",
      "user_id": "user_01WxYzAbCdEfGhJkMnPqRsTu"
    }
  ],
  "has_more": true,
  "next_page": "cGFnZV90b2tlbl9leGFtcGxlXzE3MzQ1Njc4OTA="
}
```

**Who is the member?** The single object in `data` names the person in two ways. The `email` field gives the address, `jane.doe@example.com`, and the `user_id` field gives the user identifier in tagged ID form, `user_01WxYzAbCdEfGhJkMnPqRsTu`.

**What do the dates refer to?** Both describe the membership. According to `created_at`, this membership was created on 12 March 2025, and according to `updated_at`, it was last updated on 14 March 2025. The values follow RFC 3339, a standard text format for dates and times. They are filled in here, but either one can be null in another record, so a report built on this data needs a way to show a missing date.

**Is this the complete group?** No. `has_more` is `true`, meaning more records exist past this result set. The developer takes the string in `next_page` and supplies it as the `page` query parameter of the following request.

**Is there anything else to read from the member?** The object ends there. `created_at`, `email`, `updated_at` and `user_id` are the four fields that each member carries.